A LinkedIn post by a creator marketing leader showed influencer scripts getting a first-pass check against a brief with Claude Cowork. That example reached a Miro employee who was spending large amounts of time catching small errors in creator content, and it prompted her to try the product. The employee was Nicole Judson, Miro's Influencer Marketing Manager, who recounted this in a customer Q&A with Anthropic.